**I copied a Claude Code transcript file into a second project by hand as a backup. Now, from a third folder, resuming by ID says it can't find the session. Shouldn't two copies make it easier to find?**

Two copies have the opposite effect. When `claude --resume <session-id>` finds nothing in the current project directory or its git worktrees, Claude Code searches the other projects on the machine. That cross-project search accepts the ID only if exactly one other project has a transcript (the saved conversation file) containing messages for it. With a hand-copied duplicate there are two candidates, and Claude Code reports not-found instead of picking one arbitrarily. When no stored session matches an ID, the message you get is:

```text
No conversation found with session ID: <session-id>
```